A two-person team building a legal-drafting assistant wants each client firm to cover its own Claude usage, and they hope to promise firms that the setup will stay fixed for a year. Linked billing on Claude Platform fits the goal: a customer organization approves the app and pays for that usage at its own rates. The promise of stability is the problem. Linked billing is part of Claude Platform OAuth, which is a Beta Service. That means prerelease software, provided under the developer's agreement with Anthropic (the Commercial Terms of Service, for example) and the Service Specific Terms. During the beta, endpoints, parameters and behavior can change, and the service might not be suitable for production use. The team should read those terms before launch and avoid telling firms that the integration's details are fixed.